**Glossary of Claude Tag API terms**

These entries cover the Claude Tag API, a beta offered to Claude Enterprise organizations and no others.

**Claude Tag.** Claude working in Slack as a teammate. A mention in a channel prompts Claude to respond in the thread.

**Claude Tag API.** The interface through which an organization's own systems configure and audit the Slack channels where Claude Tag works, so that nobody does it by hand. A typical case is a company that gives each new project a channel with its own instructions for Claude.

**Claude Tag Bundle.** A named set of access to your tools. The API attaches one to a Slack channel or to a Slack workspace.

**Enterprise Admin API key.** The credential the API uses. You ask your primary owner to create it. Anthropic's samples take it from `ANTHROPIC_API_KEY`.

**`read:claude_tag`.** The scope every key for this API needs.

**`write:claude_tag`.** The additional scope a key needs in order to make changes.

**`settings`.** A field on channel and workspace objects. On a channel it holds stored values only and leaves out inherited ones. An `enabled` value of `null` means the channel inherits whether Claude is on, and you find the outcome by reading what applies in that channel.

**`sources`.** The field that names which level each stored value comes from. Instructions stored on a channel are recorded as a list such as `[{"type": "slack_channel", "slack_channel_id": "slch_011CZkZmRt4vNq8sHbYw2KdX"}]`. A workspace object uses entries of the form `{"type": "slack_workspace", "slack_workspace_id": "slws_011CZkZnWa7xPc3uJfZe5LgT"}`.